**Tried handing async tools to `NewToolRunner` in Go. Did I misconfigure something?**

*New to the Claude API. My ordinary tools run through the runner, so I assumed async ones needed an option I hadn't found.*

No option exists for it. The tool runner in Anthropic's Go SDK (`BetaToolRunner`, a beta helper that repeats the request, execute, reply cycle for you) has no support for async tools, so those have to be driven by a loop you write yourself.

Be careful about which loop you write. The everyday manual pattern, where you define `ToolParam` values, check `StopReason`, run the tools and return `tool_result` blocks, is not the model to copy here. Async tools have a dedicated pattern of their own, and your loop should be built on that one.